In Claude Managed Agents on Amazon Bedrock (beta), the session-level `session.status_idle` event appears only after all threads have gone idle, which makes it the wrong trigger for showing a person an MCP server's request. A thread blocked on such a request emits `session.thread_status_idle` with `requires_action` as its `stop_reason.type` and the request's event id listed in `stop_reason.event_ids`. The event to respond to, immediately on arrival, is `agent.mcp_elicitation`.